`claude-opus-5-5` is the advisor model to use in the Claude API advisor tool (beta) when an organization doesn't meet the data retention requirement of an advisor such as Claude Opus 5.6. It goes in the tool definition's `model` field:

```json
{"type": "advisor_20260301", "name": "advisor", "model": "claude-opus-5-5"}
```

Keeping the retention-requiring advisor makes the request return `400 invalid_request_error`. An invalid pairing of executor (the request's top-level `model`) and advisor returns that same error, and `claude-opus-5-5` is not a valid advisor for `claude-fable-5-1` or `claude-mythos-5-1` executors.